Cheaper runs at the same quality are what the owner of a Claude-powered subtitle translator wants. The owner has also said that the glossary file must not be touched. A helper subagent that knows none of this could easily propose a quality tweak that edits the glossary.

In eval hill-climbing, the analyzer subagent that proposes each round's change is briefed with three things beyond its train traces and scores. It gets the current version of the artifact being iterated on, here the translation prompt. It gets the agreed scope and the off-limits list, which names the glossary. It is also told which metric this round is targeting. For round 1 that target is the agreed goal, lower cost in this case, along with the guardrail metrics that must hold while it moves, such as the translation quality score.